**We run the Claude Platform MCP tunnel proxy on managed Kubernetes, and its logs show `IP validation failed: <ip> is not a private address` for an in-cluster service. How can that be?**

The upstream MCP server's hostname resolved to an address outside RFC1918, and by default the proxy dials only `10.0.0.0/8`, `172.16.0.0/12` and `192.168.0.0/16` as SSRF protection. Some managed distributions allocate the Service CIDR outside those ranges. Check with:

```bash
kubectl get svc kubernetes -n default -o jsonpath='{.spec.clusterIP}'
```

If the address is legitimate, add the narrowest covering CIDR to `upstream.allowed_ips`. That setting replaces the RFC1918 default, so also list the private ranges your other upstream servers use. Avoid `0.0.0.0/0` outside local testing, because it turns SSRF protection off. MCP tunnels are in research preview.